File uploads in Claude Managed Agents (beta) work in two parts: the developer uploads files, then mounts them in the sandbox, the environment in which the agent handles files. Once mounted, the files are available for reading and processing. This covers files going in. Files coming out follow another route: the agent writes output to `/mnt/session/outputs/` inside the sandbox, and the developer lists that output through the Files API with the session ID as `scope_id`, a filter that requires the `managed-agents-2026-04-01` beta header.